Output tokens are priced at five times input tokens on Claude Haiku 5.5, Claude Sonnet 5.5, Claude Opus 5.5, Claude Fable 5.2, and Claude Fable 5.1. That ratio makes a request for shorter answers an effective way to reduce Claude API cost. Agent loops add to the effect: whatever the model writes is sent back as input on every later turn, so a lengthy answer is charged once as output and then repeatedly as input.